A developer who wants to reach Claude Models on Google Cloud (Google managed) from a terminal can send cURL requests to the Agent Platform endpoint, and application code can use an Anthropic SDK client such as Python's `AnthropicVertex`. One tool is unavailable for this Google-operated offering: the `ant` CLI has no support for it.